**Which unusual ranges can be declared?**

Wen operates a very large corporate network that uses part of `240.0.0.0/4` internally, while VPN clients hold addresses in `198.18.0.0/15`. She wonders whether Claude Code can be told to trust a sign-in server in either range.

The `gatewayInternalNetworks` managed setting (Claude Code v2.1.268 or later) lists IPv4 blocks in which `/login` accepts a Claude apps gateway, the self-hosted service between Claude Code and the model provider. Blocks inside `240.0.0.0/4` are allowed, since some large networks use it as internal unicast space.

A block may not overlap space that is never an organization's network:

- `198.18.0.0/15` and `192.0.0.0/24`, which VPN and NAT64 clients hold as local addresses
- the documentation ranges `192.0.2.0/24`, `198.51.100.0/24`, and `203.0.113.0/24`
- the reserved ranges `0.0.0.0/8` and `192.88.99.0/24`
- multicast `224.0.0.0/4`

Wen declares her block inside `240.0.0.0/4` and omits the VPN range.